Shoppers who get a recommendation from an assistant built on the Claude Messages API may want to know the reasoning behind it. Claude can return a readable summary of that reasoning in each thinking block, ahead of the answer, and a request costs the same whether or not the summary is included. The same text helps when a prompt produces odd answers and needs debugging. The setting is `"display": "summarized"`, placed next to `type` in the `thinking` field. In the Python SDK:

```python
client = anthropic.Anthropic()

response = client.messages.create(
    model="claude-opus-5-6",
    max_tokens=16000,
    thinking={"type": "adaptive", "display": "summarized"},
    messages=[{"role": "user", "content": "Is 25% off or a $15 coupon better on $120?"}],
)
```